**Q: How do I update a redirect URI on an Active Linked billing app in the Claude Console?**

Edit it on the **Settings** tab; the name and homepage are on **Appearance** and follow the same flow. Click **Save changes**. Nothing is saved yet, because a dialog box opens first.

If that dialog shows **Prove your domain**, handle the listed domains one by one: add the DNS TXT record, click **Check**, and when it reads **Proven**, click **Next domain** or **Continue**. Finish with **Save and send**, which saves the edit and submits it for Anthropic's review.

In this Claude Platform OAuth beta flow, new connections are limited to test users until approval. With invoiced billing, no review starts.